The Go and Ruby SDKs both need version 2.3.0 or later for user profiles on Claude Models on Google Cloud (Anthropic managed), and each fails in its own way before that. An earlier Ruby SDK raises `NotImplementedError`. An earlier Go SDK has only `client.Beta.UserProfiles`. Moving to the latest SDK client resolves either case, and calling the organization-level base URL is the alternative.